"I have a Claude API key in my password manager. Is that the one?" asks a developer wiring a recipe-scaling agent for a commercial kitchen to the agent server running on his own machine. It isn't. A self-hosted Claude Managed Agents server authenticates requests with its own credential, called the server API key, rather than with a Claude API key.

With the quickstart stack, the value is stored in the `.env` file under `CMA_SERVER__API_KEY`. From the directory containing that file, he copies it into the variable that the official SDK and the `ant` CLI read:

```bash
export ANTHROPIC_API_KEY=$(grep '^CMA_SERVER__API_KEY=' .env | cut -d= -f2)
```

The variable's name is still `ANTHROPIC_API_KEY`; only its content differs. He should leave Claude Code and `docker compose` out of that terminal, since they read it too.